Fetching only recent changes to Claude Academy enrollments (members' course records) from the Admin API has limits for a Claude Enterprise organization. Unchanged records can come back too. Removals go unreported, for example after a member leaves or deletes their Claude Academy data. A rejoining member's enrollment, or one with a changed email address or course title, might be missed. Save the largest `updated_at` seen (`updatedAt()` in Java, `updatedAt` in PHP, `UpdatedAt` in C# and Go) and, in the Python SDK, pass it as `updated_at_gte`.

```python
client = anthropic.Anthropic()

last_updated_at = "2026-10-08T18:04:10.250000Z"

enrollments = client.organization.academy.enrollments.list(
    updated_at_gte=last_updated_at, order_by="updated_at", order="asc", limit=1000
)
```